# Code review: a streaming chat turn that loses its summary

This Python function sends one chat turn to `claude-opus-5-6` on the Claude Messages API. It enables threshold compaction, the beta feature that summarizes older context into a `compaction` block when input tokens reach a trigger.

```python
def turn(user_text):
    messages.append({"role": "user", "content": user_text})
    reply = ""
    with client.beta.messages.stream(
        betas=["compact-2026-01-12"],
        model="claude-opus-5-6",
        max_tokens=16000,
        messages=messages,
        context_management={"edits": [{"type": "compact_20260112"}]},
    ) as stream:
        for event in stream:
            if event.type == "content_block_delta":
                reply += event.delta.text
    messages.append({"role": "assistant", "content": reply})
```

**Comment 1: not every delta is text.** `delta.text` belongs to `text_delta`. A summary comes as `compaction_delta`, with its value in `delta.content`. Branch on `event.delta.type`, and read the summary as `delta.content or ''`. To detect the start of compaction, test `event.content_block.type == "compaction"` on `content_block_start`.

**Comment 2: the stored turn omits the block.** Saving a hand-built string drops the `compaction` block. The API needs that block on later requests to continue with the shortened prompt. Ask the stream for the accumulated message and append all of its content.

The revised body of the `with` statement:

```python
        for event in stream:
            if event.type == "content_block_delta":
                delta = event.delta
                if delta.type == "compaction_delta":
                    print(f"[compacted: {len(delta.content or '')} chars]")
                elif delta.type == "text_delta":
                    print(delta.text, end="", flush=True)

        message = stream.get_final_message()
        messages.append({"role": "assistant", "content": message.content})
```

**Comment 3: keep the request settings.** The function already passes `betas=["compact-2026-01-12"]` and the `compact_20260112` edit on every turn, which matches the intended cycle: append the whole response, add the next user message, send again. Non-streaming code does the same with `client.beta.messages.create` and `response.content`.